**Q: A teammate published a new version of our Claude skill without going through Terraform. We manage that skill with `anthropic_beta_skill`. Am I right that the next apply will push our Terraform files again?**

That's right. When someone publishes a version of a skill outside Terraform, the next apply of the Anthropic Terraform provider's `anthropic_beta_skill` resource publishes the files declared in Terraform again.

A version that the resource publishes contains only the files declared in its `file` blocks. If your teammate's edits or added files should appear in the version that Terraform publishes, put them into the configuration before you apply. The read-only `latest_version_id` attribute holds the ID of the skill's newest version.